A user of Fatima's internal help-desk client has just typed a name into a form that a paused MCP job requested. Fatima now has to send that answer back so that the job can continue.

The Model Context Protocol (MCP) Tasks Extension proposal SEP-2663 (created 2026-04-27, status Final) provides `tasks/update` for this. A task is the asynchronous handle for a tool call, and its questions arrive as keyed entries in `inputRequests`. In the proposal's example flow, the client replies with `inputResponses` under the same key as the request. The request was keyed `name`, so the response is too:

```json
{
  "jsonrpc": "2.0",
  "id": 6,
  "method": "tasks/update",
  "params": {
    "taskId": "786512e2-9e0d-44bd-8f29-789f320fe840",
    "inputResponses": {
      "name": {
        "action": "accept",
        "content": {
          "input": "Luca"
        }
      }
    }
  }
}
```

This shows the design as accepted. The current MCP specification is the authority on later revisions.